At a logistics company, an operator wants to let a route-planning agent finish an urgent job that hit its spending limit, then restore the limit afterwards. The developer plans a toggle that switches the limit off and on again.

That toggle cannot work with a Claude Managed Agents session budget, the spend cap set when a session is created. Removing it is done by updating the session with `budget: null`, and the resulting `session.updated` event carries `budget: null` with no separate flag, so a listener detects removal by reading that field. Removal is one-way: once removed, a budget can never be re-added to that session.

To give the job more room while keeping a ceiling, the developer should change the cap instead, setting `max_list_cost` to a value strictly greater than the cost consumed so far. `budget: null` suits only sessions that may run uncapped from then on.